A factory training coordinator has footage of a packing line with no narration at all, only machines, workers' hands and labels on a control screen. He wonders whether an assistant could tell him what happens in it and show him where. According to its Claude marketplace listing, the VideoDB connector covers this case. With it, Claude analyzes scenes, actions and on-screen text shot by shot, and the listing states that this includes videos without speech. The answers and summaries Claude gives come backed by playable clips of the relevant moments, so the coordinator can watch the exact stretch behind each statement. He would share the video and ask for a shot-by-shot account of the actions and the text shown on the screen, then play the attached clips to check it.